**Test plan: agent behavior on Claude Opus 5.6 after Claude Sonnet 5**

*Scope.* A Messages API scheduling agent that uses server tools and client tools together, uses context editing, and returns its final answer through a tool.

**Case A: a response without text.** Run a task that ends with the answer delivered in a tool call. The case passes if the application processes a response that contains no text. Any application whose model answers through a tool needs this handling on Claude Opus 5.6, whatever model it came from.

**Case B: the mixed tool loop.** The tool loop is the code that handles tool calls and returns their results. Exercise it with a task that involves both kinds of tool. Combining server and client tools makes this check part of every migration to Claude Opus 5.6.

**Case C: saved tool results.** Run a long task with context editing on, and confirm that the agent saves its tool results. The check applies to Claude Sonnet 5 and Claude Sonnet 5.5, and to Claude Opus 5.5, 5, 4.8, 4.7, 4.6, 4.5 and 4.1. It isn't listed for Claude Sonnet 5.6.

**Case D: system messages after tool results.** Our agent sometimes receives a decision or a handoff note in a system message that follows tool results. Inspect those messages and confirm that each one now has an introductory line. All starting models share this step.

**Case E: effort sweep.** Repeat the task set at several effort levels and record the results for each. Trying more than one level is expected from every starting model, and code from Claude Sonnet 5 should also set its effort level explicitly.